**Snake case, camel case or method chain?**

How code reaches the memory calls of Claude Managed Agents memory stores (beta) depends on the SDK language. Snake case appears in Python and Ruby as `client.beta.memory_stores.memories`, and in Rust as the method chain `client.beta().memory_stores().memories()`. Camel case is used by TypeScript in `client.beta.memoryStores.memories`, by Java in the chain `client.beta().memoryStores().memories()`, and by PHP in `$client->beta->memoryStores->memories`. All of these paths end at the same three method names: `create()`, `update()` and `retrieve()`.